**Q: `getVideoMaxQuality()` gave me a 3. That means 720p, yes?**

Yes. In the Zoom Video SDK for Web, `stream.getVideoMaxQuality()` returns a VideoQuality enum value, where 0=90P, 1=180P, 2=360P, 3=720P and 4=1080P. There is also `stream.isSupportHDVideo()`, which reports whether 720p is supported. The Zoom plugin for Claude (anthropics/knowledge-work-plugins) says in its web reference to always check HD capability before enabling HD:

```javascript
const stream = client.getMediaStream();
const hdSupported = stream.isSupportHDVideo();
const maxQuality = stream.getVideoMaxQuality();
```